Checking read_csv options for a newly added dataset in the anthropics/healthcare fraud-detection skill does not require a fresh download, because the check can run on files already in the cache. Once it is done, the detector mapping goes into REFERENCE-DATA.md and any quirk of the dataset goes into `scripts/CLAUDE.md`. The check itself is run with the `--ingest-only` flag:

```
node scripts/fetch-reference.js <q> <name> --ingest-only
```